Offering Enterprise Frontier Safeguards (EFS) to customers, a beta capability that keeps their safety data in your bucket or theirs, requires Anthropic's approval for your company. To ask about that approval, contact your Anthropic account team. A company with no account team contacts the Anthropic sales team at https://claude.com/contact-sales. There is also a prerequisite: if your company isn't approved to use EFS itself, it has to apply for EFS first.